# Decision guide: which `systemPrompt` form to use in the TypeScript Agent SDK

The `systemPrompt` option of the Claude Agent SDK for TypeScript accepts four shapes. Leaving it `undefined` gives the session a minimal prompt.

| You want | Pass |
|---|---|
| A prompt you wrote yourself | a string |
| Claude Code's own system prompt | `{ type: 'preset', preset: 'claude_code' }` |
| Claude Code's prompt plus your instructions | the preset object with `append` |
| A custom prompt whose fixed part is cached | an array of strings |
| A custom prompt with `snapshot` set | `{ type: 'custom', prompt }` |

**Is prompt caching the goal?** The technique depends on who owns the prompt. For a custom prompt, place the exported `SYSTEM_PROMPT_DYNAMIC_BOUNDARY` constant in the array, after the static strings and before the per-request ones. The static part can then be cached. For the `claude_code` preset, set `excludeDynamicSections: true`. Per-session context then moves into the first user message, which improves prompt-cache reuse across machines.

**Should the prompt be rebuilt during a session?** A session records its prompt on the first request and reuses it. Setting `snapshot: false` rebuilds the prompt on every request instead. The preset object has a `snapshot` field, but a bare string or array has nowhere to put one, so a custom prompt needs the `{ type: 'custom', prompt }` wrapper. That wrapper and the `snapshot` field both require TypeScript Agent SDK v0.3.257 or later.

```typescript
import { query } from "@anthropic-ai/claude-agent-sdk";

const result = query({
  prompt: "Review the latest changes",
  options: {
    systemPrompt: {
      type: "preset",
      preset: "claude_code",
      append: "List findings as short bullet points.",
      excludeDynamicSections: true,
    },
  },
});
```